Years of lesson plans, scanned worksheets and family photos have piled up in Henrik's Google Drive. The retired music teacher made a folder called "Sort later" long ago and has been dropping files into it ever since. Finding one particular score now takes him several searches.

Claude in Chrome can be used to organize files in Google Drive. Claude Academy, which publishes practical examples of using Claude, lists this task as "Organize files in Google Drive", a 15-minute use case tagged Personal. Henrik's route to it starts at academy.claude.com/use-cases. That page has three headings, Claude.ai, Claude Cowork, and "More ways to use Claude", and the Google Drive example is under the last of them, labeled Claude in Chrome.